**Q: I'd expect the Zoom Team Chat path with `{userId}` in it to be the "user-level" way to get or update one channel, and the shorter path to be account-level. Have I got that right?**

It is the other way around. The Team Chat reference in the partner-built Zoom plugin for Claude (anthropics/knowledge-work-plugins) shows two sets of Zoom Team Chat API paths for a single channel, each with GET, PATCH and DELETE.

The shorter path, `/chat/channels/{channelId}`, is under the Chat Channels tag, and its operation IDs carry the words "UserLevel": `getUserLevelChannel`, `updateUserLevelChannel` and `deleteUserLevelChannel`.

The longer path, `/chat/users/{userId}/channels/{channelId}`, is under the Chat Channels (Account-level) tag. Its operations are `getChannel`, `updateChannel` and `deleteChannel`.